**Office-hours transcript: sending things the TypeScript types don't know about**

**Student:** I'm using the Anthropic TypeScript SDK, and I need to send a parameter called `baz` that isn't in the documented Claude API. The compiler rejects it.

**Instructor:** Only the compiler objects. When the code runs, the SDK never checks the request against its type. Silence that one line:

```typescript
client.messages.create({
  // ...
  // @ts-expect-error baz is not yet public
  baz: "undocumented option"
});
```

**Student:** Where does `baz` land in the HTTP request?

**Instructor:** Usually the verb decides. For `POST` it joins the body, and for `GET` it joins the query.

**Student:** You said "usually."

**Instructor:** There are two exceptions, and neither raises an error. `DELETE` requests lose the extra parameter. So does any call that takes no query or body parameters to begin with, and `client.messages.batches.retrieve()` is one of those.

**Student:** I need it on exactly that call.

**Instructor:** Then use a request option, `query` or `body`, as the final argument:

```typescript
client.messages.batches.retrieve(id, {}, { query: { baz: "value" } });
```

Keep in mind that these options replace what the method would send there. They don't add to it.

**Student:** Last case. Suppose the whole endpoint is undocumented, so no method exists.

**Instructor:** Call the verb on the client. `client.get`, `client.post` and the other HTTP verbs accept a path and options:

```typescript
await client.post("/some/path", {
  body: { some_prop: "foo" },
  query: { some_query_arg: "bar" }
});
```

**Student:** Do I give up retries that way?

**Instructor:** No. Options configured on the client, retries included, apply to those requests too.